**`cgroup: fork rejected by pids controller in`**

This text in the host's kernel log, together with a cgroup's path, shows that a Claude Code self-hosted runner reached its `pids.max` limit, the cgroup's cap on processes and threads. Look for it with a tool such as `dmesg`. The kernel writes the line only the first time it refuses a process or thread in that cgroup, so search the whole log and not just recent entries. Runners execute Claude Code cloud sessions in self-hosted environments, which are in public beta on Team and Enterprise plans.